**Q: Could you show me a complete `anthropic_federation_rule` for a deploy pipeline? I learn best from a full block.**

The Anthropic Terraform provider (public beta) documents this example, with placeholder IDs:

```terraform
resource "anthropic_federation_rule" "example_federation_rule" {
  issuer_id = "fdis_01SDCCSbTxrXDpWc1phhtcfK"
  match = {
    claims = {
      event_name          = "push"
      ref                 = "refs/heads/main"
      repository_id       = "123456789"
      repository_owner_id = "987654321"
    }
  }
  name        = "prod-deploy-pipeline"
  oauth_scope = "workspace:developer"
  target = {
    service_account = { service_account_id = "svac_01SDCCSbTxrXDpWc1phhtcfK" }
  }
  workspace_id = "wrkspc_01AbCdEfGhJkLmNpQrStUvWx"
}
```

The `match.claims` map holds exact-match pairs checked against the verified JWT. It pins four claims: `event_name` to `"push"`, `ref` to `"refs/heads/main"`, and specific values for `repository_id` and `repository_owner_id`. The rule grants the `workspace:developer` scope to a service account target in the one workspace named by `workspace_id`.